# Decision guide: where should an end customer's Claude requests go?

Use this guide if your customers ("end customers") apply directly to Anthropic for zero data retention (ZDR) on Covered Models. On the Claude API you maintain one workspace with ZDR and one with 30-day retention. Approval shows as an `active` data retention exemption status on the end customer's user profile.

| Situation | Action |
|---|---|
| Status is `active`, and the request is the end customer's internal use | Send it through the ZDR workspace. |
| Status is `active`, but the request comes from the end customer serving Claude to its own customers | Keep it in the 30-day retention workspace; ZDR covers internal use only. |
| Status was `active` and no longer is | Move the requests back to the 30-day retention workspace. |
| You want to stop offering ZDR to this end customer | Notify them first, then move their requests to the 30-day retention workspace. |

**Can you wait for an error to signal a routing mistake?** No. The wrong workspace accepts the request without returning an error, and Anthropic can withdraw approvals. Scheduled checks of each profile's status are how you detect a change.

**Does the traffic run on a cloud platform?** Don't assume that ZDR can be limited the way it is with workspaces. It can apply to the whole project, account, or subscription on Claude Models on Google Cloud (Google managed), Amazon Bedrock and Microsoft Foundry, so ask your account team how approved traffic should be sent. On Claude Models on Google Cloud (Google managed), the project that serves unapproved end customers must have ZDR off.